One reviewed analytics contract has two people waiting on it: the buyer in procurement who handles the order, and the marketing head whose budget pays for it. The lawyer asks whether a single write-up can serve both.

The audience table in the stakeholder-summary skill, part of the commercial-legal plugin in Anthropic's claude-for-legal repository, gives these readers different priorities. According to the table, procurement cares about price, renewal mechanics and approval routing, and does not care about liability cap structure. A department head, identified as the budget owner, cares whether their team can use the product, what happens if it breaks, and cost. Indemnity scope is what the table says this reader does not care about.

So the buyer's version would cover how renewal works and who approves, while the marketing head's would cover usability, failure and cost.